**Should my coordinator's system prompt say "use `send_to_agent` to message the advisor"? This is Claude Managed Agents, with three workers on the roster.**

Leave that line out, since `send_to_agent` cannot reach the advisor. In Claude Managed Agents (beta), the roster is the set of agents a coordinator delegates to, and the advisor, a model consulted mid-turn for guidance, is not part of it. The coordinator's `list_agents` tool will not show it either. It is configured as the `advisor` member of the `multiagent` block and is never an entry in `subagents.predefined_agents` or `workflows.predefined_agents`. Your three workers cannot consult it, because only the session's primary thread can. The advisor does not depend on them: it works with a roster or without one.